**I'm writing a small parser for the Claude API's `GET /v1/organizations/me` response. What does a successful reply look like?**

The reference example for Get Current Organization, a beta endpoint of the Claude API, shows a 200 response with three fields: `id`, `name` and `type`.

```json
{
  "id": "12345678-1234-5678-1234-567812345678",
  "name": "Organization Name",
  "type": "organization"
}
```

All three values in that sample are strings at the top level of one JSON object. The `id` is `"12345678-1234-5678-1234-567812345678"`, the `name` is `"Organization Name"`, and the `type` is `"organization"`. The endpoint's declared return type is a `BetaOrganization` object, and the data describes the organization associated with the API key that authenticated your request.